**Code review puzzle: one file in our Ruby app starts a Claude Managed Agents session with `agent: agent.id`, another passes a hash. Which one is the bug?**

Neither. `client.beta.sessions.create` takes `agent:` in both forms. The plain form is just the ID of an existing agent. The typed hash carries the ID and also names the agent's version:

```ruby
# plain ID
session = client.beta.sessions.create(
  agent: agent.id,
  environment_id: environment.id,
  async_tools: {type: "enabled"}
)

# typed hash with the version
session = client.beta.sessions.create(
  agent: {type: "agent", id: agent.id, version: agent.version},
  environment_id: environment.id,
  async_tools: {type: "enabled"}
)
```

Either form goes together with `environment_id:` and options such as `async_tools:`, `resources:` (for example files to mount) and `vault_ids:` (vaults holding MCP credentials). The agent has to exist already: create it once during setup and store its ID.